Someone in an incident thread may ask "how big is the incident", "did the fix help" or "is traffic back to normal". All three questions are answered by showing how the one metric that the incident moved has behaved over time. The claude-tag-oncall plugin, in the GitHub repository anthropics/claude-tag-plugins, gives this picture a fixed shape in its charts reference (`references/charts.md`) and calls it the volume graph.